**Q: Accuracy is the standard metric for classification, so that's all our Claude API spam-detection eval tracks. Is there a reason to add anything else?**

Yes. When a classification-style eval has both positive and negative cases, prefer precision, recall and specificity to accuracy alone. For a spam detector they read like this:

- Precision is the share of messages flagged as spam that really are spam.
- Recall is the share of actual spam that gets flagged.
- Specificity is the share of legitimate messages correctly left unflagged.

Accuracy merges all of this into one figure, so it can't show whether the errors are missed spam or false alarms. Check the label distribution too, and put the majority-class baseline (always predicting the most common label) next to the model's scores.